**I need a different bucket name for my half-finished EFS storage destination. Can I change it through Finish setup?**

**Finish setup** won't do that, since it retains the AWS account and the bucket name you typed originally. To set up Enterprise Frontier Safeguards (EFS, in beta) customer-owned storage on Amazon S3 under another name, begin over with **Connect storage** in the Claude Console, the dialog that hands you the setup file and tests the result. This comes up, for example, when **Test setup** fails on "Another organization's External Storage" and you need a new bucket with a separate key and roles. **Finish setup** is for returning to test the destination you already entered.